At the extremes of a parameter range, a CAD feature may fail to rebuild, and geometry may self-intersect. Both happen routinely during variant generation, so a batch should keep running when they occur, with the failure and what failed reported for the variant concerned. That is the policy of design-space-explore, the Claude for Manufacturing skill for Autodesk Fusion, which states that "A failed regeneration is expected, not a bug."